Two buttons appear in the mock-up for an esports team-management assistant's settings page: "Disconnect this app" beside each linked service, and "Disconnect everything" at the bottom. The backend developer needs one call behind each.

The assistant runs on Claude Managed Agents (beta), with each coach's logins stored as credentials in a vault, the per-user collection that sessions reference by ID. Vaults have two archive endpoints, and they line up with the buttons:

```
POST /v1/vaults/{id}/credentials/{cred_id}/archive
POST /v1/vaults/{id}/archive
```

The first archives one credential. Its secret payload is purged, and its key (`mcp_server_url` or `secret_name`) stays visible and becomes free for a replacement. The second archives the whole vault and cascades to every credential in it, purging the secrets while retaining the records. After the second call, future sessions that reference the vault fail, and sessions already running continue.